**Q: What actually comes with the TouchDesigner plugin for Claude?**

The TouchDesigner plugin in the Claude plugin marketplace includes Tdmcp, which runs on your own computer, plus six skills:

- td-general, for core conventions and the skill map
- td-build-planning, for planning builds
- td-chop-family, for building CHOP chains
- td-colab, for collaborative mode
- td-comp-architecture, for component design
- td-dat-family, for DAT operations

CHOPs and DATs are TouchDesigner operator families, and each has a skill of its own in this set. Using the plugin requires TouchDesigner to be installed with the tdmcp.tox component running in it.